Some crypto organizations book gains and losses to one combined Realized Gain/Loss account instead of two separate ones, so Claude asks about this preference rather than assuming it. A chart of accounts holding nothing but a generic "Inventory Asset" account gets a recommendation: add dedicated accounts, per asset or per wallet, for the assets or wallets that are significant. Both behaviors are set out in Step 2.5, the account gap analysis, of the TRES Finance plugin's `tres-erp-rule-suggestions` skill.